**The account-research skill in the Common Room plugin**

Anthropic's knowledge-work-plugins GitHub repository includes a partner-built Common Room plugin, which connects Claude to Common Room's MCP server. One of its skills, account-research, researches a company with Common Room data, and it covers companies that are not yet in the user's workspace. Requests such as "research [company]", "tell me about [domain]", "pull up signals for [account]", "what's the tech stack at [domain]", "who's on the buying committee at [company]" and "who are we missing at [company]" trigger it, as does any account-level question.

Step 0 concerns the user. The skill instructs Claude to fetch the `Me` object, which holds the user's title, role, personas and segments, and to default all queries to the user's own segments, called "My Segments", unless the user asks for a broader view.

Step 1 classifies the request into one of five interaction patterns:

1. **Full overview:** fetch the full property set and produce a briefing.
2. **Targeted question:** fetch only the relevant properties and answer in 1–3 sentences, not a brief.
3. **Sparse or missing data:** say what Common Room has. No record leads to Prospector, which holds companies outside the workspace, and limited data leads to web search.
4. **Combined reasoning:** fetch the data, then reason over it.
5. **Buying committee:** handle questions such as "Who are we missing at acme.io?"

The skill also defines company context: what the user's company sells and who it sells to, its ICP. Claude is told to load this only when a step uses it, for fit, ICP or positioning, and not for plain lookups. The first place to look is `Me.company`, which gives the company's name, domains and a summary. If that is empty, Claude looks the company up as an Organization, then searches the web, and if neither helps, asks the user once per session.